The notebook validation stack of the Claude Cookbooks repository is the set of automated tools that maintain code quality there, and it has three parts. nbconvert executes notebooks for testing. Ruff is described in the contributing guide as a fast Python linter and formatter with native Jupyter support. Claude AI Review provides code review using Claude.